For an internal dashboard, Ravi wants each newly published claude.ai add-on to show what it contains, whether a scan flagged it, and who uploaded it. He had planned to collect this through a form.

The Create Plugin response (`POST /v1/organizations/plugins`, Plugins API, Claude Enterprise organizations only) already carries it, as in this example:

```json
"components": [
  {"description": "description", "name": "review-pr", "type": "skill"}
],
"content_scan": {"assessment": "warn", "reason": "credential_exposure", "status": "completed"},
"created_by": {"email_address": "user@example.com", "type": "user_actor", "user_id": "user_01WxYzAbCdEfGhJkMnPqRsTu"}
```

Here a `components` entry has `description`, `name` and `type`. The `content_scan` has `assessment`, `reason` and `status`, and `created_by` is a `user_actor` with `email_address` and `user_id`. All three can be null: when components are not enumerated, the served version is unscanned, or no creator is recorded. Ravi also handles `created_by` being an `api_actor` with `api_key_id`.